**Q: I'm new to all this, and "give your agents a big goal" sounds abstract to me. Is there a concrete case where an agent came up with something useful without being asked?**

Anthropic gives one in its June 24, 2026 article "Building effective human-agent teams." An internal tools team had set a north star, meaning an ambitious, wide-reaching goal that guides the choice of work, to "make product onboarding more helpful." An agent on that team proactively recommended copy revisions to the error messages in the onboarding flow. According to the article, those changes measurably increased onboarding success the following week. The case illustrates the article's Lesson 3, which is to set a north star to make agents more proactive.